**Q: I've written JSON Schema for years. Can I drop my existing schema, nested address object and all, into an MCP elicitation form?**

Not with the nesting. When an MCP server (specification 2026-07-28) sends a form-mode `elicitation/create` request to collect user input, its `requestedSchema` accepts only a restricted subset of JSON Schema:

```ts
requestedSchema: {
  $schema?: string;
  type: "object";
  properties: { [key: string]: PrimitiveSchemaDefinition };
  required?: string[];
};
```

`type` must be `"object"`, and `properties` maps each field name to a `PrimitiveSchemaDefinition`, meaning a string, number, boolean or enum schema. The `required` array of names and the `$schema` string can both be left out. Every property has to sit at the top level, so the parts of your address would each need to be their own top-level property.